**Question:** I put our operator service account's token in `ANTHROPIC_AUTH_TOKEN` in a shared environment file, so my cURL script can check linked customers. The same file feeds a service that uses the Anthropic SDK with federation. Surely the SDK just ignores it?

**Answer:** It doesn't. Both the Anthropic SDK and the CLI would take `ANTHROPIC_AUTH_TOKEN` in place of Workload Identity Federation, so your service would authenticate with that token instead of federating.

Move the variable out of the shared file and set it only where cURL runs. For Claude Platform OAuth linked billing (beta), that is the script calling `GET /v1/user_profiles/{id}` with the header `authorization: Bearer $ANTHROPIC_AUTH_TOKEN`.